# Code review: wrong first arguments in an organization admin script (Anthropic TypeScript SDK)

The script under review passes the parent resource's ID first in every call. The `p1` to `p4` variables are params objects.

```ts
await client.organization.federation.rules.workspaces.remove(federationRuleID, { ...p1 });
await client.organization.serviceAccounts.workspaces.remove(serviceAccountID, { ...p2 });
await client.organization.workspaces.rateLimits.update(workspaceID, { ...p3 });
await client.organization.workspaces.members.remove(workspaceID, { ...p4 });
```

All four lines need a fix. Each request path holds two IDs, and the first argument is the one at the end of the path.

**Line 1** sends DELETE /v1/organizations/federation_rules/{federation_rule_id}/workspaces/{workspace_id}, so it expects the workspace ID and returns `WorkspaceRemoveResponse`. The rule ID leads only in the sibling calls `list` (GET, `FederationRuleWorkspacesPageCursor`) and `add` (POST, `FederationRuleWorkspace`).

**Line 2** has the same shape: DELETE /v1/organizations/service_accounts/{service_account_id}/workspaces/{workspace_id}, workspace ID first, `WorkspaceRemoveResponse` back. Its siblings `list` (GET, `ServiceAccountWorkspaceMembersPageCursor`) and `add` (POST, `ServiceAccountWorkspaceMember`) do start with the service account ID.

**Line 3** posts to /v1/organizations/workspaces/{workspace_id}/rate_limits/{rate_limit_id}, takes the rate limit ID and returns `WorkspaceRateLimit`. The workspace ID belongs first in `rateLimits.list`, a GET on /v1/organizations/workspaces/{workspace_id}/rate_limits returning `WorkspaceRateLimitsPageCursor`.

**Line 4** is DELETE /v1/organizations/workspaces/{workspace_id}/members/{user_id}, which takes the user ID and returns `MemberRemoveResponse`. On that path, `retrieve` (GET) and `update` (POST) also lead with the user ID and return `WorkspaceMember`.

The corrected calls are:

```ts
await client.organization.federation.rules.workspaces.remove(workspaceID, { ...p1 });
await client.organization.serviceAccounts.workspaces.remove(workspaceID, { ...p2 });
await client.organization.workspaces.rateLimits.update(rateLimitID, { ...p3 });
await client.organization.workspaces.members.remove(userID, { ...p4 });
```